# Background session behavior in older Claude Code versions

Several background session errors looked different, or didn't appear at all, in earlier Claude Code releases. Check your version against these thresholds when what you see doesn't match current messages.

**Before v2.1.247: silent hangs.** A session's terminal runs in a host process under the background service. A dead host process could pass all of the service's liveness checks. Opening the session showed `opening… · esc to cancel` indefinitely, while `claude attach <id>` waited and reported no error.

**Before v2.1.248: old prompts re-ran.** If a session's saved conversation had been removed by transcript cleanup, opening its row ran the original prompt again rather than refusing. A task from weeks earlier could return to the foreground this way.

**Before v2.1.260: no discard route.** When `claude rm` refused to delete a session because its worktree held unpushed commits, the message named neither the branch nor the commits, and it offered no way to discard them. Deleting the session is still possible on those versions:

```bash
git worktree remove --force --force <path>
claude rm <id>
```

Use the path that the refusal printed. Git requires `--force` twice for a locked worktree. This sequence loses uncommitted changes but keeps the branch and its commits.

**Before v2.1.268: a different layout for the refusal.** The summary of unpushed commits sat on the `kept` line itself. When `claude rm` couldn't produce a summary, the `kept` line carried the words `worktree has commits that are not pushed anywhere` in its place.